**The `limit` query parameter for Bedrock thread events**

`limit` is an optional query parameter of List Session Thread Events, the beta Claude Managed Agents endpoint on Amazon Bedrock (`GET /anthropic/v1/sessions/{session_id}/threads/{thread_id}/events`). It sets the maximum number of results per page and is a number in int32 format. The default is 1000 and the maximum is also 1000, so `limit` can shrink a page but cannot make it larger than the default.